When a sales team wants to see every tracked rival in one list and also have in-depth material on each, it can ask Claude to build that interface in React. The list view covers all the competitors named in the request, such as DataGuard, BackupPro and SecureVault, and each has its own detailed battlecard (a competitive reference card for sales reps). The look is open to direction in the same prompt, for instance clean, flat and dense with metrics, like a modern analytics tool. The result is a competitive intelligence dashboard built by Claude.